**Our Primary Owner is on leave. Is the Claude Enterprise key setup stuck until she's back?**

*We've got a key ready in Google Cloud KMS and would like to keep the project moving.*

Her absence needn't block you. On Claude Enterprise, either an Owner or the Primary Owner can set up customer-managed encryption keys (CMEK), the feature where Anthropic encrypts certain data at rest with a key held in your cloud. Anyone with the Owner role qualifies. Your key location works as well: Claude Enterprise accepts keys in Google Cloud KMS, AWS KMS, or Azure Key Vault. The organization has to be eligible and have CMEK turned on through your Anthropic account team. Confirm the choice of key carefully, because it can't be removed or replaced once attached.